A recipe-sharing site lets people log in with their Claude account. First logins succeed, but the background job that renews each session rejects every new ID token because of a `nonce` mismatch. The developer had reused one validation function for both paths.

The rejection comes from that shared check. In signing in with Claude, a Beta Service, a refresh (a token request with `grant_type` set to `refresh_token`) returns an ID token when its scopes include `openid`. That ID token, the signed JWT that identifies the person, keeps the same `sub` as at sign-in. It has no `nonce`, `auth_time`, `email_verified`, or `amr`.

The site should skip the `nonce` check on ID tokens that come from a refresh and stop expecting the other three claims there. The unchanged `sub` still tells it which account the token belongs to.